**`tool_choice` of type `tool` and the browser toolset**

A `tool_choice` of type `tool` names one tool for Claude to call. With the Claude API's browser use toolset, `browser_toolset_20260801`, it may not name `browser`, and it may not name a member tool such as `read_page` or `left_click` either. Both forms are unsupported on client toolsets, whose calls your application executes, and the request is refused with `invalid_request_error` before Claude runs.